**Listing photos that already live online**

Priya's real estate site hosts its listing photos publicly. To get descriptions from Claude, her server downloads each one, encodes it as base64 text and converts every WebP to JPEG first, just in case.

On the Claude API, both steps can go. An `image` content block accepts the `url` source type in place of `base64`, so Claude can read a hosted picture from its address. The accepted formats are JPEG, PNG, GIF and WebP (`image/jpeg`, `image/png`, `image/gif`, `image/webp`), which makes the conversion unnecessary. For an animation, only the first frame is used.

Priya checks two conditions before simplifying. Amazon Bedrock and Claude Models on Google Cloud (Google managed) take only base64 sources. An organization admin can also block `url` sources by turning off **Allow images and PDFs by URL** in the Claude Console.